A workspace ARN constraint on `aws-external-anthropic:*` acts as a silent filter in a Claude Platform on AWS IAM policy. The wildcard includes account-scoped actions, but the constraint removes them: `CreateWorkspace`, `ListWorkspaces`, the encryption key actions and the account-scoped telemetry destination actions are among those lost. Some related abilities survive. Through `UpdateWorkspace`, the role can attach an already-registered encryption key to its own workspace. With a telemetry destination's ID, it can add its workspace to that destination or remove it.